**Is there an official tool for poking at my MCP server while I build it?**

*I've just written my first Model Context Protocol server and I have no idea whether it really works. Do people write their own test client, or is there something standard?*

There is a standard one. The MCP Inspector is the reference developer tool for testing and debugging MCP servers. You get it from one npm package, `@modelcontextprotocol/inspector`, and that package puts three clients behind a single binary: a Web client for the browser, a CLI client for scripts, and a TUI client, which is an interactive terminal interface. You don't pick separate downloads for these. You run the same package and choose the client when you launch it.